An operations engineer at a film-festival submissions platform is writing a runbook for letting the deadline-tracking agent look things up online. On a self-hosted Claude Managed Agents server, enabling the web tools, `web_search` and `web_fetch`, takes four steps:

1. Check that the inference provider supports the web tools the agent needs.
2. If a model gateway is in use, have its owner confirm that it forwards both tool definitions unchanged to a provider that runs them. A gateway that rejects them makes every turn fail for agents with the default toolset.
3. Turn the tools on in the settings file.
4. Apply the change.

```yaml
web_tools:
  enabled: true
```

The runbook should also carry a warning: text from a session can leave through search queries and fetched URLs, reaching the provider's search service and the sites that agents read.